**Q: Where did the lock option go in group settings? I'm on my organization's Config page in Claude for Government and most settings no longer offer it.**

It was removed for most group settings. Claude for Government release 2026.11.19.1 took the lock option out of an organization's group settings on the **Config** page, with three exceptions: the **Allowed connectors**, **Approved plugin sources**, and **Blocked plugin sources** lists still have it. Your earlier work wasn't undone, because values and locks that were already saved stayed as they were. You can still remove a saved lock. Outside those three lists, though, the group settings no longer offer the option to add one.